**Worked example: adjusting a Windows setup for Claude Code 2.1.341**

A developer on Windows uses background sessions in `C:\work\app`, runs `claude -p` from a script, and has just updated to Claude Code 2.1.341. Five things need attention.

**Folder trust.** Background sessions and demo mode (`IS_DEMO`) now ask for folder trust. To skip the question, the developer edits `~/.claude.json`, writing the Windows path with `/`:

```json
{ "projects": { "C:/work/app": { "hasTrustDialogAccepted": true } } }
```

The project has a submodule. Claude now asks before using a worktree of another repository that the developer hasn't trusted. In VS Code, chats start only in trusted folders, the home folder included.

**A different account.** The script continues a session that began under another API key. Under a change that was rolling out in 2.1.341, `claude -p` stops first. The developer adds `--allow-account-switch`; setting `CLAUDE_CODE_DISABLE_ACCOUNT_DIALOG=1` would also work.

**An old hook.** A `PreToolUse` hook doubles backslashes in commands, and Bash now refuses most commands changed that way. The developer removes it: such a hook isn't needed since 2.1.340 and can make `rm` delete the wrong files. Bash also asks before writing, moving or deleting shortcuts (`.lnk`) and system files.

**MCP sign-in.** The way sign-in picks its local port changed. This provider accepts only one port, so the developer sets it with `--callback-port`.

**Auto mode and connectors.** Auto mode tells Claude to stop only the programs it started, so stopping any other program takes a request from the developer. In claude.ai connectors that the organization limits, tools with no setting of their own ask before every use.